**Is the Security posture data from the Compliance API a nightly snapshot?**

*I assumed these results came from some scheduled scan. How old is the data I get back?*

No scheduled scan feeds this endpoint. The Compliance API's Security posture endpoint, `GET /v1/compliance/organizations/{organization_id}/security_posture`, returns an entry for most of an organization's security controls, and it evaluates every control when you call it. The `evaluated_at` field in the response holds the time of that evaluation:

```json
"evaluated_at": "2027-02-09T09:00:02.417305Z"
```

Use that timestamp to label the results in your own reports. Each request runs the evaluation again, so two calls are two separate evaluations. One limit applies: a change from the last few minutes might not show yet.